# The Microsoft Docs Plugin: An Overview

Microsoft Docs is a plugin in the Claude plugin marketplace. It connects Claude directly to the official Microsoft documentation published on learn.microsoft.com, which gives Claude access to documentation, API references and code samples. The coverage named in its marketplace listing includes Azure, .NET, Windows, Microsoft 365 and Power Platform, with other Microsoft technologies beyond those.

## Purpose

The listing presents the plugin as a way to obtain accurate, up-to-date technical information. It says that the plugin helps prevent hallucinations, meaning answers that sound plausible but are invented, by grounding responses in first-party Microsoft content. First-party content is material that Microsoft itself publishes about its own products.

## Tools

Three core tools come with the plugin:

1. **Semantic search** runs across Microsoft's documentation library. A semantic search matches on meaning rather than only on exact words.
2. **Full-page fetching** retrieves a whole documentation page and converts it to markdown, a plain-text formatting syntax.
3. **Code sample search** is a dedicated search for code samples, and it can be filtered by language.

## Skills

Alongside its tools, Microsoft Docs includes three skills, each aimed at a particular kind of task. Their names are `microsoft-docs`, `microsoft-code-reference` and `microsoft-skill-creator`. The plugin therefore has three tools and three skills, and the two sets are separate parts of it. The first skill, `microsoft-docs`, also shares its name with the plugin as a whole.